A student building a web app in VS Code runs a test command, gets a long error, and is tired of pasting terminal output into the chat. She also keeps typing out which files she has open. She wonders whether Claude can look for itself, and whether she can control that.

Claude Code 2.1.345 added tools for this in VS Code. They let Claude see her recent terminal commands together with their output, and list her open tabs. On that version, the failing command and its error are available to Claude without a paste.

Control comes through permission rules. A rule can make each of these tools ask before it is used, or turn it off. She could, for example, have the terminal tool ask and turn off the one that lists tabs.